Scaling a family recipe up or down normally means redoing the arithmetic for every ingredient. A digital version can handle that with a serving size adjuster that recalculates the amounts automatically, and it can also carry cultural background on the dish and show the handwritten original at the bottom in a framed presentation. To get this, a user uploads the recipe to Claude and asks for an interactive recipe artifact, which Claude delivers as HTML.